An admin whose organization runs on Bedrock hands out nothing, while Vertex AI members receive a Google client ID and secret, Foundry members a Foundry API key, and gateway members a gateway token. The token or key becomes unnecessary once Microsoft sign-in (connection through the Office work account) is both configured and available to the member. Claude Desktop's helper script and its other sign-ins don't carry over. These rules cover member credentials for Claude for Microsoft 365 with sign-in turned on in the Enterprise Admin Console.